Wait briefly and retry: that is how a client should react when an event has just shown up on the Activity Feed and the request for its proof fails with `404`. In the Access Transparency transparency log (beta, Compliance API), this status can simply mean the request came too early, before Anthropic published a signed checkpoint that reaches the event's position. Such a checkpoint usually follows the event very quickly. The endpoint with this behavior is the inclusion proof endpoint, `GET /inclusion`.